A finance analyst at a logistics company has to report what the organization spent on Claude last quarter, in dollars, and she wants the total split into parts instead of delivered as a single figure. The beta organization Analytics API on the Claude platform has an endpoint for this, named Get Cost By Dimension:

```
GET /v1/organizations/analytics/cost
```

It returns cost in USD across a date range, broken out by dimension, meaning an attribute by which the total is divided. That fits her need on both counts: the quarter is a date range, and the breakout supplies the split. She should not confuse it with `GET /v1/organizations/analytics/usage`, the neighboring by-dimension endpoint, which reports token usage and not dollars.